**My understanding is that scan-plugins turns the check red whenever Claude flags a plugin. Is that the default?**

It isn't. The scan-plugins action in anthropics/claude-plugins-community is non-blocking out of the box: its `fail-on-findings` input defaults to `false`, and findings appear as `::warning` annotations and a step-summary table. To hard-block, turn the input on:

```yaml
with:
  fail-on-findings: "true"
```

With that setting, two situations fail the job. The first is a verdict of `passes:false` for a plugin. The second is an entry that could not be reviewed at all, which the action lists as "not assessed".